On a Linux server, a machine-learning engineer keeps datasets in `/data` and asks Claude Code to clear that directory. Her allow rule normally approves deletions, yet this one is handled differently, and she wonders why a folder she created herself is special.

Its position is the reason. Claude Code protects critical paths from `rm` and `rmdir`, and a target counts as critical when it is:

* the filesystem root
* a top-level directory, meaning any direct child of the root, such as `/usr`, `/etc` or `/data`
* the home directory
* the working directory or one of its parents

Because `/data` sits directly under the root, it qualifies just as `/etc` does. No allow rule approves an `rm` or `rmdir` whose target Claude Code recognizes as a critical path, and what happens next depends on the session's permission mode.